**Q: I opened the anthropic-sdk-ruby repo with Sorbet in my editor and I'm seeing "Duplicate type member" errors, and jump-to-definition sometimes lands in the wrong place. Did I break something?**

Both are known caveats listed in the repository's CONTRIBUTING.md. Sorbet, one of the two type checkers the Anthropic SDK for Ruby supports, should mostly work out of the box when you edit the library directly. However, `*.rb` and `*.rbi` files are colocated in the same project, and that causes two problems. Sorbet might get confused on go to definition and may not always navigate to the correct location. Also, each generic type in the `*.rbi` files carries a spurious "Duplicate type member" error. The guide says these issues should not otherwise manifest when the library is used as a dependency.